When a group of people each need a printed certificate, the work is to produce one page per name in a matching layout, with the reason, the date and signature lines in place. The Claude marketplace plugin built for this job is Certificate Maker. Given the list of names, it returns a finished page for every person, all sharing one design.